An agent loop for Claude Sonnet 5.5 might be tempted to strip or edit summarized notes before sending the conversation back, especially with up-front thinking turned off. It should keep them as they came. A client reads a summary, but passing the block back in the assistant turn gives the model its full note. These are the `thinking` blocks that the Claude API returns under `between_tools` whenever a note written between tool calls runs longer than a sentence or two.